**Q: I'm new to the knowledge-work-plugins repo. Does the plugin customizer have any guidance on how to learn about my company before it tailors a plugin?**

Yes. Anthropic's knowledge-work-plugins GitHub repository has a plugin called cowork-plugin-management, and that plugin contains the cowork-plugin-customizer skill. The skill includes a reference file, `search-strategies.md`, titled "Knowledge MCP Search Strategies". Its path is `cowork-plugin-management/skills/cowork-plugin-customizer/references/search-strategies.md`.

The file describes its contents as "Query patterns for gathering organizational context during plugin customization." It lists search terms and clues for finding the tools an organization uses, such as its chat or CRM product, and for finding values such as workspace IDs and team conventions.